**What actually happens between handing over my PowerPoint template and getting something back from the ppt-template command? Does anything get checked?**

There is a validation step. The ppt-template command in Anthropic's anthropics/financial-services repository lays out this workflow for Claude:

1. Analyze the template's structure, meaning its layouts, placeholders and dimensions.
2. Generate a skill directory containing `assets/` and `SKILL.md`.
3. Create an example presentation to validate the result.
4. Package the skill.

After those steps, Claude delivers the packaged skill to you. The example presentation is the check, and it comes after the directory is generated and before packaging. What you receive at the end is the packaged PPT template skill built from your file.